# How a Claude Tag gateway replaces stored credentials

Claude Tag can call your internal systems without holding a long-lived credential for them. The piece that makes this possible is a gateway, a service you run between Claude and those systems. Each request Claude sends to the gateway carries a short-lived, signed identity token. The token names your organization and the agent behind the request, where an agent is Claude's identity in one Slack channel. The gateway verifies the token, decides what that agent is allowed to do, and passes the request on with your own credentials.

Two claims carry the identity. The `sub` claim names one agent in one organization and begins with your **Subject prefix**:

```
wimse://identity.anthropic.com/org/<your organization ID>/agent/
```

The `tenant` claim repeats the organization ID that appears between `/org/` and `/agent/`.

Anthropic issues tokens for every organization from the same issuer, so the gateway has to confirm on every token that it belongs to your organization. This is the **subject check**, which is required and which you implement yourself. Its strongest form accepts only an explicit list of your agents' full subjects. The minimum form rejects any `sub` that lacks your prefix, or pins `iss` and `tenant` together. The **connection check** is a different thing: the console runs it once, when you connect the gateway, to confirm that the subject check is being performed.

After the gateway accepts a token, the token goes no further. The gateway never forwards it downstream and puts your credential in the `Authorization` header instead. It treats the request path as untrusted and attaches the credential only after confirming that the exact address it is about to call still points at your own service, and that the service will read it as a route the agent may use.